An engineer at a plant-nursery marketplace keeps a personal `ANTHROPIC_API_KEY` exported in her shell profile for side experiments. From that same terminal she's about to restart the company's self-hosted Claude Managed Agents stack on Docker Compose, as part of a rollback, and she doesn't want the server making model calls with her credentials.

Left as it is, the terminal would cause exactly that. Compose hands the values of three variables to the server, and the server uses them for its model calls. Clearing them is part of preparing the terminal where Compose commands run:

```bash
unset ANTHROPIC_BASE_URL ANTHROPIC_API_KEY ANTHROPIC_AUTH_TOKEN
```

She runs this before any `docker compose` command. The same preparation applies when redeploying the old release and later, when reapplying the limit that deletes idle sessions' `/workspace` files.